Compiled schema size is subject to internal limits in Claude structured outputs, on top of the explicit limit of 256 tools with `strict: true` per request. A request that meets the explicit limit can still exceed the internal ones. It then receives a 400 error with the message `Schema is too complex for compilation.` That message refers to the combined complexity of the request's schemas, which exceeds what can be efficiently compiled. Some limits differ on Claude 5.5 and earlier models.